# Questions and answers: agents, environments and sessions on your own Managed Agents server

These answers cover self-hosted Claude Managed Agents on the Docker Compose development stack, with the `ant` CLI already pointed at the local server.

**What does a minimal agent definition look like?**
It is a Markdown file. The frontmatter sets the name, model and tools, and plain text follows it. Save this as `quickstart-agent.md`:

```markdown
---
name: Quickstart agent
model: claude-opus-5-6
tools:
  - type: agent_toolset_20260401
---

You are a helpful assistant.
```

Then create the agent with `ant apply --yes quickstart-agent.md`.

**Will this agent stop for my approval before it uses a tool?**
No. The file equips the agent with the built-in tools and allows it to run them without checking with you first.

**`ant apply` printed a `404`. Did creation fail?**
If the message says that the CLI `could not determine the organization and workspace`, nothing is wrong. That warning comes first on a self-hosted server, and the agent is created right after it.

**Which environment do I pass when I start a session?**
The Compose stack provides one named `compose-sandbox`. Select it by that name to get its ID:

```bash
ENVIRONMENT_ID=$(ant beta:environments list --format raw \
  --transform 'data.#(name=="compose-sandbox").id' --raw-output)
```

**How do I get from an agent name to a running session?**
Resolve the name to an ID the same way, pass both IDs to `ant beta:sessions create`, and store the new session's ID for later commands:

```bash
AGENT_ID=$(ant beta:agents list --format raw \
  --transform 'data.#(name=="Quickstart agent").id' --raw-output)
SESSION_ID=$(ant beta:sessions create --agent "$AGENT_ID" \
  --environment-id "$ENVIRONMENT_ID" --transform id --raw-output)
```